**Can I promote someone to admin in our Console organization over the API?**

I assumed any role a member can hold is also one I can set. The sample response for the role-update call even shows `"role": "admin"`, so I planned to send `{"role": "admin"}`.

**Answer:** That plan won't work. The `admin` role cannot be assigned through the API, even though it appears in the example response. For Console and API organizations, the Claude API's Update User endpoint (`POST /v1/organizations/users/{user_id}`) accepts four roles: `user`, `developer`, `billing` and `claude_code_user`. Your request body has to name one of those, as in `{"role": "billing"}`. The `managed` value isn't in that list either; it belongs to Claude Enterprise organizations.